**Stopping repeated timeouts on non-streaming requests in Claude Code**

Re-sending doesn't help when Claude needs more time to generate a response than the timeout gives a non-streaming request, because each new attempt hits the same timeout. To reach the failure sooner, restrict the number of re-sends to something small, even `0`. In Claude Code v2.1.285 and later, that limit is `CLAUDE_CODE_NONSTREAMING_TIMEOUT_RETRIES`, which has no value until you set one. The request fails at whatever limit you choose.

```bash
export CLAUDE_CODE_NONSTREAMING_TIMEOUT_RETRIES=0
```